Release week is approaching at a small game studio, and Daniel, who manages the builds, wants to try an AI assistant on the large pull request that holds the launch fixes. He has never run it in this repository before.

Two best practices from the FAQ of the Claude Code GitHub Action (anthropics/claude-code-action) fit his case. One is to test in a separate branch before using the action on important PRs. The other is to review Claude's changes carefully before merging.

The action's branch behavior makes both relevant: on an open PR, Claude pushes directly to the existing PR branch, so its commits would land on the launch branch itself. Daniel first tries the workflow in a separate branch. When he later uses it on the launch PR, he reads Claude's changes carefully and merges only after that review.